A median and a range for the earliest broken turn, the fraction of conversations that break at all, and a figure for how much of the sample replayed thinking together describe a Claude API integration before anything is fixed. On preserved-thinking models such as Claude Mythos 5.2, a break means that rewritten history invalidated earlier reasoning. These three measurements form the baseline, which comes second in the preserved-thinking migration report. Ahead of it sit five recorded assumptions: quality bar, enforcement status, platform and model, traffic classes and scope.